**Four mistaken beliefs about Managed Agents in the Anthropic Rust SDK**

Developers who come to Managed Agents, a beta part of Claude Platform, often bring assumptions that do not hold for the Rust crate. Each belief below is followed by its correction.

*"My program should build a fresh agent whenever it starts a job."* An agent is a stored definition (name, model, system prompt and tools), and it persists after the process that created it exits. Create it one time, keep its ID, and hand that ID to every later session:

```rust
use anthropic::types::beta::sessions::SessionCreateParams;

let params = SessionCreateParams::builder()
    .agent(&agent_id)
    .environment_id(&environment_id)
    .build();
let session = client.beta().sessions().create(params).await?;
```

Here `environment_id` is the stored ID of the environment in which the session runs.

*"A beta feature means that I have to attach a beta header."* The Managed Agents methods sit under `client.beta()`, and they put the required header on the request themselves. Your code has nothing to set.

*"Every cloud platform client in the crate offers the same methods."* Among the cloud platform clients, just two expose Managed Agents: `platforms::aws` and `platforms::google_cloud`. The others lack these methods.

*"The `auto` permission policy means that tool calls never stop."* A permission policy governs whether a tool call needs approval. With `BetaManagedAgentsPermissionPolicy::auto()`, a call can still pause and wait for a decision. The loop in your application that reads the session's event stream must respond to such calls, either by asking a person or by applying a rule that you wrote. If nobody is watching the run, deny the call, and never approve every paused call.